**Folder naming for `inbound/` in litigation-legal?**

The folder name, called a slug, follows the pattern `[type]-[sender-short]-[yyyy-mm]`: the kind of item, a short form of the sender, then year and month. The `inbound/` README of the litigation-legal plugin in Anthropic's anthropics/claude-for-legal repository gives these illustrative examples:

```
demand-rec-acme-2026-04
subpoena-smith-v-us-2026-04
regulator-ftc-inquiry-2026-04
preservation-vendor-2026-04
```

The prefix `demand-rec` marks a demand letter received, `subpoena` marks a third-party subpoena, `regulator` marks a regulator inquiry, and `preservation` marks a preservation letter received. The names and dates in these slugs are samples of the convention, not real matters.